Accrual is the default accounting method when Claude fetches a monthly P&L from QuickBooks for month-end work, and it stays the default unless the user has told Claude that the business runs cash-basis. The same request covers every account and spans the whole target month, first day through last. These instructions, which apply to the Profit and Loss report pulled via the QuickBooks connector, come from the month-end-prep skill of Anthropic's small-business plugin.